A smoke test at a farm irrigation company keeps failing. It runs a script that has an agent deploy `main` to staging and draft a release note, then compares the printout with a saved text file. The two never match.

The script is Anthropic's Python tutorial client for async tools in Claude Managed Agents (beta, header `managed-agents-2026-04-01`), which let a slow custom tool run while the client messages the agent. Its agent uses `claude-opus-5-6`. The client prints the text of every `agent.message` event:

```python
case "agent.message":
    for block in event.content:
        if block.type == "text":
            print(block.text)
```

Those messages usually hold the draft and the deploy's outcome, but their wording and order differ between runs, so an exact comparison cannot be relied on. The test can check the last line instead, where `Session idle: end_turn` shows that the turn is over.